**Q: Claude Code won't run a `gh api` call against our own GitHub host. It says `GH_HOST names a host other than github.com`. What should I tell Claude?**

Ask Claude to name the host on the command itself by passing `--hostname <host>` to `gh api`. For example:

```
gh api --hostname ghe.example.com repos/my-org/my-repo/pulls
```

A sibling message, `GH_REPO names a host other than github.com`, needs the same flag plus one more change. In that case, also have Claude replace the `{owner}` and `{repo}` placeholders in the command with real names, the way `my-org` and `my-repo` are spelled out in the example above. Both messages can appear in the Claude Code CLI, the Desktop app and cloud sessions.